`prompt` is one of the three hook events in Inference hooks, alongside `tool_call` and `file`. Inference hooks are the Claude Enterprise feature in which an organization's AI security server, an HTTPS service, allows or denies what is sent to it. The `prompt` event fires a single time per governed inference request, and it does so before inference begins. It depends on the **Check prompts and tool calls** setting, which is on by default.